Claude's replies to a user are not altered when an uploaded skill or plugin goes through a security check, because the check takes place outside that person's regular session. An Enterprise organization can therefore have uploads and edits reviewed for malicious content without the review affecting Claude's answers. The feature responsible is called skill and plugin scanning, and it is offered on Enterprise plans.